A financial analyst finds that Claude can't read a labeled Excel workbook on SharePoint. She downloads it and uploads the copy into her conversation, and the label list doesn't stop it. Her administrator, who configured the block, wants to know where its reach ends.

The block is the `sensitivityLabels` list on the local Microsoft 365 connector in Claude Desktop. The connector checks a file's or email's Microsoft Purview sensitivity label before handing the item to Claude or changing it. File checks start with version 2.37337.1 and email checks with 5.1231.0.

Content that reaches Claude by another route is outside the list. Three such routes aren't covered: files that users upload, folders on the device, and other connectors. The analyst's upload is the first of these. Because of these gaps, the list should not replace the organization's own access controls.